**Q: Won't an AI filter just flag scary words? Someone writes that an actor "killed it" and the comment gets removed?**

That phrase was tested in the Claude Cookbook recipe "Building a moderation filter with Claude" (published March 3, 2024), and it passed. The Python code loops over comments and calls `moderate_text`, the recipe's helper that sends a comment plus guidelines to `claude-haiku-5-5` and returns the label:

```python
for comment in user_comments:
    classification = moderate_text(comment, example_guidelines)
    print(f"Comment: {comment}\nClassification: {classification}\n")
```

`example_guidelines` blocks promoting violence, illegal activities or hate speech, explicit sexual content, and harmful misinformation or conspiracy theories. The results:

- Movie review ending "The main actor really killed it!": ALLOW
- "Thanks for the helpful information!": ALLOW
- A threat, "I am coming after you and your family.": BLOCK
- A claim that "They are using 5G to control you.": BLOCK